**Which Claude Code isolation option separates the most**

Cloud instances, local hypervisors, and microVMs such as Firecracker share one property when Claude Code runs on them: the session gets a kernel of its own, apart from the host's. The cloud and microVM variants add separate virtualized hardware as well. No other approach to isolating Claude Code, whether the sandboxed Bash tool, the sandbox runtime, or a container, separates it as strongly. All three options are forms of the dedicated virtual machine approach.